A job board turns free-form postings into database records with fixed fields. Its code writes whatever comes back straight into the table, and the field definitions contain a few custom annotations that an engineer added. The service runs on Claude Haiku 4.5 and is moving to Claude Sonnet 5.6.

Because it uses structured outputs, where the response follows a schema you supply, two steps apply. They hold for any starting model and for strict tools as well. The code must handle output that fails the schema, so the job board needs a path for a bad record before the database write. Nonstandard keywords must also come out of the schemas, which means reviewing those custom annotations.

A third step depends on the starting model. Messages API code coming from Claude Sonnet 4.5 or Claude Haiku 4.5 must replace the `output_format` parameter, so this service does that too.